Selecting the right permission is not always enough for a Claude Enterprise key to fetch the Activity Feed, open user content, read organization data, or delete a chat. All four tasks also depend on the Compliance API being turned on. In that order, the tasks map to the Enterprise Admin API key scopes `read:compliance_activities`, `read:compliance_user_data`, `read:compliance_org_data`, and `delete:compliance_user_data`, none of which has any effect while the API is off.